The `tools` parameter in a Message Batch request's `params`, sent to the Claude API's beta `POST /v1/messages/batches` endpoint, serves two purposes. One is workflows in which the developer runs client-side tools and functions with input that the model generates. The other is more general: a tool can be defined whenever the developer wants the model to produce output in a particular JSON structure, since each tool's `input_schema` describes the shape of the `input` that appears in `tool_use` content blocks.